A ski resort's status bot runs on Go, and its summit-conditions function currently hands back a bare string like `20°C, Sunny`. The developer is unsure what shape the function must have before Claude can use it.

For the tool runner (beta) in the Claude API's Go SDK, which runs tools when Claude calls them, that function becomes a handler passed to `toolrunner.NewBetaToolFromJSONSchema`. A handler accepts a `context.Context` and an input struct, and returns an `anthropic.BetaToolResultBlockParamContentUnion` together with an `error`:

```go
type SummitInput struct {
	Peak string `json:"peak" jsonschema:"required,description=Peak name"`
}

func summit(ctx context.Context, input SummitInput) (anthropic.BetaToolResultBlockParamContentUnion, error) {
	return anthropic.BetaToolResultBlockParamContentUnion{
		OfText: &anthropic.BetaTextBlockParam{Text: "20°C, Sunny"},
	}, nil
}
```

Text goes into the union's `OfText` field as a pointer to an `anthropic.BetaTextBlockParam`, whose `Text` holds the string. The second return value is `nil` in this successful case.